"Connect a personal Microsoft account to Claude" is the title of an entry in Anthropic's Claude changelog. It announced that individual users can now link their own Outlook.com, Hotmail, Live, or MSN account to Claude. The connection brings in two Microsoft services, Outlook and OneDrive. The changelog files the entry under the product Claude, the feature Plugins, and the account type Individual.